A field inspector received a new computer and wants to bring her Claude chats along without waiting for IT to copy folders. In Claude Desktop on Claude for Government, she can do this only where an administrator has turned on **Export and import between computers**, which is off by default.

With the setting on, she saves a zip file of her computer account's Claude Desktop data and imports it on the new machine. The file needs careful handling. It is unencrypted, and any user in the same tenant who has the setting on can import it, not only the person who made it.

The administrator deciding whether to enable this should know that the file doesn't pass through the Claude for Government service, and the service keeps no record of exports or imports.